**Q: Our support bot on Claude Haiku 5.5 gets noticeably pricier per request once chats run long. Is there one setting that fixes this?**

Look at the compaction trigger. Claude Haiku 5.5 charges long context prices on prompts over 100,000 tokens. Threshold compaction on the Messages API summarizes the conversation once the prompt reaches a token count, and a trigger set far enough under 100,000 keeps requests at the lower prices.

Anthropic measured this on October 21, 2026, with 45-request cached sessions that added 10,000 tokens of filler per user turn. At a 90,000-token trigger, no prompt grew past 97,269 tokens and a session cost $0.082 USD. The default 150,000-token trigger cost $0.272 USD per session at list prices.